**Q: We run Claude Managed Agents with a self-hosted sandbox. I was planning to use vault environment variables to hide API keys from the agent. That works the same way there, right?**

It doesn't yet. In Claude Managed Agents (beta), `environment_variable` vault credentials are not yet supported with self-hosted sandboxes. Where that credential type is supported, it puts an opaque placeholder in the sandbox and swaps in the real secret at egress, so the agent never sees the value.

You can reproduce the behavior yourself. Run your own proxy that replaces placeholder values with the real secrets as requests leave your self-hosted sandbox. In that setup, your proxy performs the substitution step.